Field researchers upload messy sensor logs to a soil-monitoring service, and the service asks Claude to tidy them. The developer built the feature around the first code execution tool, so every step is phrased as a Python task, even simple jobs such as renaming files or producing a JavaScript snippet for the dashboard.

The code execution tool lets Claude run code in a sandboxed environment, and its original version was limited to Python. On September 2, 2025, Anthropic launched v2 of the tool in beta, replacing that Python-only version. The second version provided Bash command execution and direct file manipulation, including writing code in other languages.

With v2, the developer can let Claude handle the log files through Bash commands, edit them directly, and write the dashboard snippet in JavaScript. The September 2025 release of v2 was a beta.